Get Tunnel Certificate, the deprecated Claude Admin API endpoint that returns one certificate registered on an MCP tunnel, uses the HTTP method GET on this path:

```
GET /v1/organizations/tunnels/{tunnel_id}/certificates/{certificate_id}
```

Both placeholders are filled with IDs: first the tunnel's, then the certificate's. The route will be removed after a migration window, and `/v1/tunnels` on the Claude API supersedes it for new integrations.